**Measuring Claude Code adoption and developer output**

Adoption rates and usage by developer show how a team is using Claude Code, and they are grouped under team analytics. Session duration, commit frequency and the count of pull requests (PR count) are grouped under productivity. The document that tracks both sets is the Claude Code ROI Measurement Guide, a walkthrough for calculating return on investment kept in the GitHub repository anthropics/claude-code-monitoring-guide.